A museum's digital team is generating captions for its catalog in bulk. To match each answer with its object, the developer plans to label requests with file paths such as `paintings/1890/room 4.jpg`.

In the Message Batches API, which processes many Messages requests asynchronously, that label is the `custom_id` field, and it has strict rules. Each `custom_id` must be unique and 1 to 64 characters long. It may contain only alphanumeric characters, hyphens and underscores, matching this pattern:

```
^[a-zA-Z0-9_-]{1,64}$
```

The file path breaks the pattern because of its slashes, space and period. A label such as `paintings-1890-room_4` satisfies it. When converting paths this way, the developer also checks that no result exceeds 64 characters and that two different files never collapse into the same value.